**Choosing what a tenant usage key can read**

Creating a key in the Claude for Government tenant admin portal involves a choice labeled **This key can read**, found in **Settings > Admin API keys**. For a tenant usage key (beta), which pulls usage and estimated cost across organizations from the Analytics API, the option to pick is **Usage and cost reports**. Making a key with that option selected resolves the 403 error that reports `missing_scope` for `read:analytics`.